**Q: Where do the policy files live in the openshell-policy quickstart, and what is each one for?**

Every kind of agent in this claude-quickstarts reference gets a folder, `policy/profiles/<p>/`, with three files. `ceiling.yaml` is owned by a person and signed, and it sets the most network access that kind of agent may hold. `policy.yaml` has the starting grants, and `task.md` completes the set. The public keys trusted to sign ceilings are listed in `policy/signers.yaml`.

What every NVIDIA OpenShell sandbox needs, regardless of profile, is in `policy/base.yaml`. It is the simpler demo's `../openshell/policy.yaml` with the API's host and port turned into placeholders, and a test holds those two files to the same grants.